**Q: What is the "variant manifest" in Anthropic's claude-for-manufacturing plugin, and which skills use it?**

The variant manifest is a handoff contract, meaning a file that defines the shape one skill emits and another consumes. In the claude-for-manufacturing plugin, found in the GitHub repository anthropics/claude-plugins-official, the `design-space-explore` skill emits the manifest and the `trade-study-report` skill consumes it. The contract is at version 4.

Several of the plugin's contracts are assigned to a numbered chain of skills, but the variant manifest belongs to no chain. The contract describes it as the same producer-consumer relationship that `breakdown-diagnosis` has with `daily-production-report` in Chain 4.